For a crossword-construction tool, an engineer starts building a per-publisher table that records each publisher's Claude usage tier, service tier and available models. She expects a request that a publisher pays for to follow that publisher's row.

The table isn't needed. With Linked billing, a beta feature of Claude Platform OAuth, setting `bill_to` to `user_profile` in `billing_policy` (beta header `user-profiles-billing-2026-10-01`) decides whose organization Anthropic charges, and the request still executes in the organization of the operator, meaning the company that runs the app. The operator's rate limits, usage tier, model access and service tier govern it, as do the operator's data retention and encryption keys. She can plan throughput and model choices for all publishers from her own organization's settings, whichever side pays for a given Claude API request.